**Q: A coworker hit an error in Claude and I'm writing to support for him. What should I put in the message?**

Include three things in your first message to Claude support: his work email address, any error messages or screenshots he has, and when the issue started. Collect these from him before you open the support messenger.

Putting them up front avoids an extra round of questions from the support team. That matters because Anthropic's support for Claude is asynchronous: a specialist investigates and replies later in the same conversation. If you want your coworker to answer follow-up questions himself, reply from the conversation's email thread and cc him, and his replies will join the conversation.